`permissions.blockWritesOutsideWorkingDirectories` (Claude Code v2.1.314 or later) is a Boolean allowed in user, project, local, or managed settings. A `true` in any file that the session loads turns the write block on, while `false` equals leaving it unset. A repository can therefore enable the block for itself but can't cancel yours. Lifting it means deleting the key from each settings file that sets it and restarting Claude Code. Cloud sessions are a caveat: Claude Code might not apply the key there, since the file tools run in a container that serves as the boundary.